# Decision guide: the Linear × Claude Managed Agents bridge isn't replying

The bridge in anthropics/claude-quickstarts (`managed-agents/linear`) relays Linear @mentions to a Claude Managed Agent and posts the answer back. When no answer comes, work out how far the request got.

**Does the bridge exit at startup with `FATAL: no agent or environment ID`?**
It found no `claude-lock.json` beside `package.json`, or the lockfile holds only one of the two IDs. Either `ant apply agents environments` never ran in this directory, it ran somewhere else, or it stopped partway. Run it again from the bridge's directory and read any error it prints.

**Did approving the install end in "Linear rejected the install"?**
The server log contains Linear's response. Usually `BASE_URL` doesn't match the Linear app's callback URL.

**Does "Thinking…" never show up in the issue?**
Linear's webhook isn't reaching the bridge. Check the webhook URL on the Linear app and confirm ngrok is up. If the log says `ignored event from org …`, a different workspace installed first, or that workspace is missing from `LINEAR_ALLOWED_ORG_IDS`.

**Does "Thinking…" appear with no reply after it?**
Open ngrok's request log:

```bash
curl localhost:4040/api/requests/http
```

- No POST to `/managed-agents/webhook` points to a workspace mismatch on the Anthropic side or an endpoint that was never saved.
- A POST answered with 401 points to a signing key mismatch.
- A `could not post to linear=…` line in the bridge's log names its own cause. Most often the `.linear-tokens.json` entry is missing; reinstall at `/oauth/authorize`.

**Does the log mention token refresh?**
`Linear refused to refresh the token for org …` means Linear answered `invalid_grant`, because the workspace uninstalled the app. Reinstall at `/oauth/authorize`. An `invalid_client` in the log is a different problem: `LINEAR_CLIENT_SECRET` is wrong.